"Nothing else reads its secrets" is one of two conditions for running Claude Code's self-hosted Agent Proxy (public beta) in a Kubernetes pod. Apart from the cluster's own controllers and administrators, no workload or account in any cluster, nor any identity it can obtain, may read the Agent Proxy key or the proxy's Secrets. None may obtain the cloud identity of the proxy or its node, run on its node, or reach its disk. Check add-ons such as a network plugin, since an add-on can have access to Secrets in all namespaces by default.